An evaluation dashboard colors its charts by model family, using a regular expression on each model's `id` and a hard-coded list of family names. The Claude Models API already supplies this grouping. Every model in the List Models response has a `line` field that names the model line it belongs to; Claude Opus 4.5 and Claude Opus 4.6, for instance, both report `opus`. Developers should read `line` instead of inferring it from `id`.

Two cases need handling. When a model belongs to no line, `line` is `null`, so the dashboard needs an ungrouped category. Anthropic might also add more lines, which means the set of values shouldn't be treated as fixed. The dashboard should build its groups from whatever values arrive and give an unfamiliar one a color of its own.